The "session expires soon" warning was added to third-party (3P) deployments in Claude Desktop v1.19367.0 (2026-07-07). It covers two kinds of sign-in: Bedrock SSO and AWS-profile sign-in. Its purpose is to give users the chance to re-authenticate before they run into an error.